**`client.Messages.New` in Go gives me a parsed message, but I want the HTTP status code and headers too. Do I have to make the request by hand?**

You can keep the normal call. The Anthropic Go SDK has the request option `option.WithResponseInto()`, which stores the raw HTTP response in a variable you declare. You still receive the parsed message as the return value.

```go
var response *http.Response
message, err := client.Messages.New(ctx, params, option.WithResponseInto(&response))
if err != nil {
	panic(err)
}
fmt.Printf("%+v\n", message.Content)
fmt.Printf("Status Code: %d\n", response.StatusCode)
fmt.Printf("Headers: %+#v\n", response.Header)
```

Pass the variable's address, `&response`, to the option. In this snippet `ctx` is your context and `params` is an `anthropic.MessageNewParams` value.